**Fast mode's move to Opus 4.7 in Claude Code**

Opus 4.7 replaced Opus 4.6 as the model that fast mode used by default when Claude Code 2.1.142 shipped on May 14, 2026. Users who preferred to stay on Opus 4.6 for fast mode had a way to do so in that release, which was setting `CLAUDE_CODE_OPUS_4_6_FAST_MODE_OVERRIDE=1`.